`join failed/auth` is one of the failure cases covered by the Video SDK Token Contract Test Spec, a reference file in the partner-built Zoom plugin for Claude. The diagnostic applies when the failure shows up on one platform only, among the Android, iOS, macOS and Unity clients sharing the backend token contract. In that case the spec says to compare claim payload handling and SDK version differences.